Writing the domain as `"zoom.us"` instead of `"https://zoom.us"` is enough to make Zoom Video SDK initialization fail on Linux, because the protocol prefix is required. The same failure occurs if `~/.config/zoomus.conf` does not exist, or if PulseAudio is not running (headless Linux needs it). In each case, the Zoom plugin for Claude explains, the call `sdk->initialize(initParams)` comes back with code 7, whose name is Invalid_Parameter.